Improved interoperability was the benefit that SEP-985 (a Model Context Protocol proposal created on 2025-07-16) named for one group of MCP clients. These were clients that could already look up protected resource metadata at the `/.well-known/oauth-protected-resource` path themselves instead of depending only on a WWW-Authenticate header. The proposal calls that ability metadata probing. Because SEP-985 reflects the design as accepted and omits later changes, the MCP specification remains the authority for present behavior.